**Self-test: correcting a stored domain or ID on a Claude Enterprise MCP tunnel**

*1. A tunnel's page in claude.ai has no **Connect tokens** section, and the install runs a release older than 3.0.0. May the operator use the correction steps?*

No. A missing **Connect tokens** section marks a research preview tunnel, as does a **Beta** badge or **Beta token**. These tunnels qualify only from release 3.0.0 on. The operator upgrades from research preview or contacts the Anthropic account team.

*2. What comes before the first edit on an Argo CD install?*

Automated sync is turned off, because it would deploy every edit at once. The operator also records `setup.skip` and sets it to `false`.

*3. A Kustomize user finds no Kustomize instructions for a step. Which ones apply?*

The Helm instructions. That fallback covers Argo CD and `kubectl apply`, including Kustomize.

*4. The ID was right and the domain was wrong. Which tokens must be requested for the correct tunnel?*

None. The operator edits the domain and moves on to deploying it.

*5. The ID was wrong. The correct tunnel's page lists the install's connect token and its unrevoked certificate authority (CA) fingerprint, but setup once passed with another tunnel's setup token. Can the credential steps be skipped?*

No. Skipping takes all three conditions: the connect token listed, the CA fingerprint listed and not revoked, and no successful setup run with another tunnel's setup token. The third one fails here.

*6. In the same situation, which credential step is still unnecessary?*

Storing a connect token, since the correct tunnel's page already has the install's token.